**Q: We already read the release notes every time. Isn't Anthropic's Claude Rearview Roadmap Review webinar just the release notes read out loud?**

Not by Anthropic's account. Its page for "Claude Rearview Roadmap Review: November 2026" gives the limits of release notes as the reason for holding the webinar. Anthropic says that Claude ships across chat, Cowork, Claude Code and the Claude Platform every month, and that release notes "can't tell you which changes matter for your org." An organization's rollout plan, in Anthropic's framing, depends on knowing both what has changed and what matters the most. The webinar was therefore pitched as a live look back by the product team that explains what each change means for admins and users.